Responses in Claude Code can fit a project's conventions from the start of every session when those conventions are recorded in a file that Claude loads automatically. That file is `CLAUDE.md`, and it sits at the root of the project. A user creates it with one command, entered a single time for each project, and no other setup step offers as much value. The command is `/init`.